**Get Queue Statistics (Claude API, beta)**

Get Queue Statistics is a beta endpoint of the Claude API, reached at `GET /v1/environments/{environment_id}/work/stats`. It returns statistics about the work queue for one environment, the one named by `environment_id` in the path. Example calls to this endpoint include the beta header `anthropic-beta: managed-agents-2026-04-01`. The response reports figures such as how many work items are waiting and how many are being processed.